# Worked example: changing an organization row in Claude Code Review

A Claude Ship admin manages Code Review, Claude's pull request reviewer, for a GitHub organization called `acme`. The **Repositories** table in **Organization settings > Claude Ship** on claude.ai starts like this:

| Repository | Code review |
| :- | :- |
| `api` | Every push |
| `web` | Manual |
| `legacy` | Off |

`legacy` shows Off because the admin clicked **Edit** on its row and turned off **Code review**, which keeps the repository listed. A Claude Approvals policy in `legacy` could still start billed reviews until someone changes that policy or turns off Approvals.

**First change.** The admin meets the requirements for covering `acme` and clicks **Edit** on its row. The **Review runs** menu has four choices: Once after PR creation, After every push, Manual (@claude review), and Off. The admin picks **Once after PR creation** and confirms. Both `api` and `web` lose their individual settings and become Once per PR. `legacy` remains Off, since a repository turned off on its own row stays off.

**Second change.** `web` gets heavy traffic, so the admin edits its row and returns it to Manual. Its setting now differs from the organization's, and the table marks it **Custom**.

**Third change.** Weeks later the admin sets the `acme` row to **After every push**. The overwrite happens each time the row is set, so `web` moves to Every push along with `api`, and `legacy` is still Off. To keep `web` on Manual, the admin has to set it on its own row again.